Checking how a Claude Code mod alters the outcome of a model request means draining a stream first. In a TypeScript test using `claude-code/testing`, call `stream.next()` repeatedly until `step.done` is `true`. The value at that point is the stub's returned object, including any change the mod's hook made to it; a stub is the hook that answers in Claude Code's place. The stream itself comes from firing the `turn.step` event with `$.turn.step`:

```typescript
const stream = $.turn.step({ turnId: 't', index: 0, model: 'claude-test', messageCount: 1 })
let step = await stream.next()
while (step.done !== true) step = await stream.next()
const result = step.value
```